Claude Fable 5.2 at `low` effort landed close to Claude Opus 5.5 at `high` effort on Anthropic's internal agentic-coding benchmark, where repository tests grade each task. Claude Fable 5.2 scored 88.9% for $1.05 USD per attempt, and Claude Opus 5.5 scored 88.4% for $1.38 USD. Neither model had an advisor. The sample sizes differ: the Claude Fable 5.2 figure comes from one attempt per task, while the Claude Opus 5.5 figure comes from five.